A museum's digital team has built an audio-tour companion from a scripted decision tree. Visitors ask about a painting, get a flat canned sentence, and stop asking. The team wants something that feels like talking with a knowledgeable guide.

Claude's current models, Claude Fable 5.2, Claude Opus 5.6, Claude Sonnet 5.6 and Claude Haiku 5.5, fit this goal because their responses are engaging, which suits applications that need rich, human-like interactions. A tour companion depends on that kind of exchange.

The team would pick a model for the Claude API, such as Claude Sonnet 5.6 (`claude-sonnet-5-6`), described as the best combination of speed and intelligence. If some answers should be briefer, for example while a visitor stands in a crowded gallery, prompt engineering, meaning the way the prompt's instructions are written, can guide the model toward the length the team wants.